Podcast hosts using an episode-prep tool want a short overview of a guest's white paper. The C# backend has already uploaded the PDF with Claude's Files API and holds the returned `FileMetadata` in `meta`. What remains is getting Claude to read it.

One Messages call does so. The user message carries two content blocks: a document block that points at the file ID, and a text block with the instruction.

```csharp
var message = await client.Messages.Create(new MessageCreateParams
{
    Model = "claude-opus-5-6",
    MaxTokens = 1024,
    Messages =
    [
        new UserMessageParam
        {
            Content = new List<ContentBlockParam>
            {
                new DocumentBlockParam { Source = new FileDocumentSource { FileID = meta.ID } },
                new TextBlockParam { Text = "Summarize this document." },
            },
        },
    ],
});
```

If the file was given an expiry that has passed, this message fails. The Files API needs Anthropic C# SDK 12.41.0 or later and no beta header.